**How to run the clause-by-clause review in `ip-clause-review`**

Step 3 of the `ip-clause-review` skill, from the `ip-legal` plugin in Anthropic's claude-for-legal repository, has Claude write one block for every IP-relevant clause in an agreement.

1. **Find the clauses.** The skill lists eleven types: assignment / work-for-hire, ownership of deliverables, improvements and derivatives, background IP vs. foreground IP (pre-existing versus newly created), license grants, IP warranties, IP indemnities, moral rights waiver, open source representations, trademark use, and confidentiality / trade secrets.
2. **Read each for its particulars.** License grants are reviewed for scope, exclusivity, territory, field of use, sublicensability, term, termination triggers, and royalty or fee structure. IP warranties are reviewed for non-infringement of third-party rights, authority to grant, and original work. IP indemnities are reviewed for scope, cap, procedure, and exclusions (user modifications, combinations, unauthorized use).
3. **Fill in the block** for each clause that is present:

```markdown
### [Section X.X]: [Clause name]

**What it says:** [plain-English summary, one or two sentences]

**What's market (for this agreement type, this side, this jurisdiction):**
[brief reference point]

**Risk:** 🔴 Critical | 🟠 High | 🟡 Medium | 🟢 Low

**Why it matters:** [one or two sentences — what goes wrong for the business
if this stays as-is]

**Proposed redline (if needed):**
> "[specific replacement language]"

**Decision call:** [If uncertain whether the clause achieves the intended IP
allocation, flag for attorney review and state the factors cutting both
ways. Do not silently decide a subjective allocation question.]
```

4. **Leave close calls to the attorney.** The last field exists for clauses whose effect on IP allocation is uncertain. The skill tells Claude to flag them for attorney review and to lay out the considerations on each side.